While sketching a Model Context Protocol integration for a lab-booking system, Hana assumes that only clients start slow, trackable work and that the server replies with a job number. Both assumptions differ from SEP-1686 (Tasks), the MCP proposal created 2025-10-20. In that design, the party attaching a task to a request is called the requestor, and it may be a client or a server, depending on which way the request travels. The requestor also generates the task ID itself, and that ID uniquely identifies the task. Hana's code therefore produces an ID such as `786512e2-9e0d-44bd-8f29-789f320fe840` on whichever side sends the request. SEP-1686 is a Final, historical record of the experimental `2025-11-25` feature, so Hana should confirm the details against the current MCP specification.